**Q: Can I swap the encryption key on my Claude customer-owned storage bucket in Google Cloud, or destroy old key versions as cleanup?**

Neither is safe to do. For Enterprise Frontier Safeguards (beta), the Terraform file `customer-bucket-setup-gcs.tf` creates the bucket along with an `HSM` Cloud KMS key that encrypts it. Leave that key as the bucket's default key.

Three further actions would make the bucket's objects unreadable, so avoid each of them:

- Disabling the key or any of its versions.
- Destroying the key or any of its versions.
- Removing the key's grant to Cloud Storage.

More broadly, changing what the file created can lose data or end Anthropic's access to the bucket.